One of the three image builds for self-hosted Claude Managed Agents on Kubernetes looks different from the others. The server and dispatcher builds name a Dockerfile with `-f` (`kubernetes/server/Dockerfile`, `kubernetes/dispatcher/Dockerfile`) and end in `--push .`. The sandbox build names no Dockerfile and points at its own directory as the build context, `kubernetes/sandbox`:

```bash
PLATFORM=linux/amd64
docker buildx build --platform "$PLATFORM" -t "$REGISTRY/cma-sandbox:$TAG" --push kubernetes/sandbox
```

In all three, `--platform` must match the architecture of your nodes, `REGISTRY` is your registry, and `TAG` is the release version.